**`/skill-doctor`**

`/skill-doctor` shows two things about skills: what each one costs and how often it is used. This is how the `single-agent-loop` skill in Anthropic's single-agent-loop-kit repository describes it. The skill moves a multi-agent system toward one agent loop that loads skills and tools on demand, and it counts `/skill-doctor` among the six commands its steps hand off to.

```
/skill-doctor
```